`slack_parent_channel` appears under `sources.guest_policy`, `sources.instructions` and `sources.model` in `anthropic_beta_claude_tag_slack_channel`, the Anthropic Terraform provider's resource for a Slack channel set up for Claude Tag. Inside it is one read-only string, `slack_channel_id`. Here the value identifies the parent channel, and it starts with `slch_`.

```text
sources.guest_policy.slack_parent_channel.slack_channel_id
sources.instructions.slack_parent_channel.slack_channel_id
sources.model.slack_parent_channel.slack_channel_id
```